**`max_age` in a Claude Approvals verdict**

`max_age` is a field of a rule's `verdict` map in the Claude Approvals policy file, `.claude/approvals.yml`. It sets how long an evaluation's results count. The value is a whole number followed by `s`, `m`, `h`, or `d`, and it ranges from `1m` to `83d`. Once that time has passed, the **Claude Approvals** check on the pull request fails with the title **Results are older than the policy allows**.

```yaml
verdict: { claude: comments, seats: 2, max_age: 7d }
```